**Telling Claude that the environment changed**

During a session, the application often notices things first: the token budget is running under a threshold, the user switched auto-approve on or off, the set of tools is different, or files on disk were modified. Such observations should reach the model with the operator's authority, not as ordinary end-user text. With the Claude Messages API and a supported model, for example Claude Sonnet 5.6 or Claude Opus 5.6, the way to deliver them is to append a `"role": "system"` entry to `messages`, known as a mid-conversation system message.